**Q: I assumed I'd have to hand-roll HTTP requests to use Claude on Bedrock from Rust. Is that still necessary?**

It isn't. The Rust SDK has an `anthropic::platforms::bedrock_mantle` module for `bedrock-mantle`, the Amazon Bedrock endpoint that runs Claude's Messages API. Install with `cargo add anthropic --features bedrock` and `cargo add tokio --features macros,rt-multi-thread`, then build a client:

```rust
use anthropic::{
    platforms::bedrock_mantle,
    types::messages::{MessageCreateParams, MessageParam},
};

let client = bedrock_mantle::ClientBuilder::from_env()
    .region("us-east-1")
    .build()?;

let question = MessageParam::user("Hello, Claude");
let params = MessageCreateParams::new("anthropic.claude-opus-5-5", [question], 1024);
let message = client.messages().create(params).await?;
println!("{}", message.text());
```

`MessageCreateParams::new` takes three arguments in order: the model ID (Claude Opus 5.5 here), the messages, and the token limit of 1024. The request is awaited, and `message.text()` returns the reply as text.